**Registering the webhook for the claude-quickstarts Vercel demo**

`https://<project>.vercel.app/api/webhook` is the endpoint of the Vercel self-hosted sandbox demo in Anthropic's claude-quickstarts repository. After the first deploy, it is registered in the Console under Manage -> Webhooks for the event `session.status_run_started`, in the same workspace as the self-hosted environment. The Console issues a `whsec_...` secret, which replaces the placeholder set earlier, and the project is deployed again:

```sh
vercel env rm ANTHROPIC_WEBHOOK_SECRET production
vercel env add ANTHROPIC_WEBHOOK_SECRET production
vercel deploy --prod
```